**Decision guide: the science itself or the work around it**

Anthropic's Claude Science product guide separates two kinds of work in a life sciences organization. Identifying which kind a task belongs to is a starting point for choosing a Claude product.

**When the task is part of the research day.** The guide describes a biologist's day as spanning literature, experiment design, data wrangling, analysis, figures, and writing, carried out with tools as varied as PubMed, Jupyter, R, a cluster terminal, scientific data renderers, and spreadsheets, among others. Claude Science (in beta) is the application Anthropic offers in response. It is intended for research use and is not designed for clinical or diagnostic decision-making.

**When the task surrounds the science.** Document, regulatory, and enterprise work is what the guide associates with the broader Claude product family. That family, which Claude Science sits inside, includes Claude Chat, Claude Cowork, Claude Code, Claude for Microsoft 365, the Claude Platform, and Claude Managed Agents. According to the guide, Novo Nordisk, the Garvan Institute, and Benchling are among the life sciences organizations using the family for this kind of work.

**When the right product is unclear.** The guide calls these products surfaces, and it covers which surface to reach for when.

**When planning a deployment.** After the question of surfaces, the guide goes deep on deploying Claude Science within a research organization and supplies customer examples along with a rollout roadmap.

**When a plan depends on a roadmap item.** Anything the guide highlights as being on Anthropic's roadmap may change, and Anthropic states that such items do not represent a commitment.